**When a Managed Agents vault credential gets validated, is the verdict just pass or fail?**

It has three possible values, not two. In the beta Claude API for vaults, the overall verdict of a credential validation probe, meaning the check run against the credential, is given by the type `BetaManagedAgentsCredentialValidationStatus`:

```
BetaManagedAgentsCredentialValidationStatus = "valid" or "invalid" or "unknown"
```

Alongside `"valid"` and `"invalid"`, the probe can come back as `"unknown"`. Code that reads the verdict therefore needs a branch for each of the three strings, because a status that is not `"valid"` may be either `"invalid"` or `"unknown"`.